The maintainer of a birdwatching log, written in Python, wants a short admin script that removes a departed member's record from Claude Platform and prints proof of which record went. The record is the member's user profile, and the script needs the `uprof_` ID stored at creation plus credentials for the organization that created it.

With the Anthropic Python SDK, the removal is one method call:

```python
client = anthropic.Anthropic()

deleted = client.user_profiles.delete(profile_id)

print(deleted.id)
```

Here `profile_id` holds the stored ID. The response repeats that ID and carries `"type": "user_profile_deleted"`, so the printed value names the profile that was removed. The operation is permanent, which makes it worth checking the variable before running the script. The member's requests should already have stopped carrying the ID.